Keeping a Claude Code Telegram bot to direct messages alone takes an empty object in one place of the Telegram plugin's config file, `~/.claude/channels/telegram/access.json`:

```jsonc
"groups": {}
```

Activating the bot in a group means adding an entry under that group's supergroup ID, such as `-1001654782309`. The entry carries `requireMention`, which says whether the bot must be mentioned or replied to, and `allowFrom`, which limits the members who can trigger it. The object collecting these per-group entries is named `groups`.